# Timeline: A Public Zoom App from First Consent to Removal

This sequence traces one user's relationship with a public Zoom app that uses PKCE (Proof Key for Code Exchange), as laid out in the `zoom-oauth` skill of the partner-built Zoom plugin in `anthropics/knowledge-work-plugins`.

**Before the redirect.** The client makes a random `code_verifier` and computes `code_challenge = SHA256(verifier)`. It keeps the verifier in the session until the callback.

**At consent.** The user goes to `https://zoom.us/oauth/authorize` with `response_type=code`, `client_id`, `redirect_uri`, `code_challenge` and `code_challenge_method=S256`. Zoom returns an authorization code.

**At the callback.** The client sends `POST https://zoom.us/oauth/token?grant_type=authorization_code&code={CODE}&redirect_uri={REDIRECT_URI}&code_verifier={VERIFIER}` with the header `Authorization: Basic {Base64(ClientID:ClientSecret)}`. Zoom issues the access token after confirming that SHA256 of the verifier matches the challenge sent earlier.

**During use.** Putting `me` in place of `userID` points a request at the token's own user. The app can GET or PATCH `/v2/users/me`, GET `/v2/users/me/token`, and GET or POST `/v2/users/me/meetings`.

**At removal.** Zoom posts an `app_deauthorized` webhook to the Deauthorization Notification Endpoint URL. Alongside `event` and `event_ts`, its `payload` carries `client_id`, `account_id`, `user_id`, `deauthorization_time` and `signature`.

**After removal.** The skill requires the app to verify the signature with the secret token, since the verification token was deprecated in October 2023, and to delete all of the associated user data.